How much autonomous work has Claude done at Mercado Libre? Numbers, please.

Anthropic's Mercado Libre case study gives two figures for the year before it was written. Agents working with human oversight reviewed more than 500,000 code submissions, and they migrated roughly 9,000 services to newer platforms. The case study presents these as Claude running the company's wide-scale autonomous changes. The agents were not unsupervised: the case study ties both numbers to human oversight.